Token exchange with PKCE (Proof Key for Code Exchange) at Zoom is the authorization code request with a `code_verifier` parameter added. The zoom-oauth skill in the partner-built Zoom plugin for Claude gives it as follows, where `{CODE}` is the authorization code and `{VERIFIER}` is the random value that the client generated at the start of the flow:

```bash
POST https://zoom.us/oauth/token?grant_type=authorization_code&code={CODE}&redirect_uri={REDIRECT_URI}&code_verifier={VERIFIER}

Headers:
Authorization: Basic {Base64(ClientID:ClientSecret)}
```